`outlook_email_search`, `outlook_calendar_search`, `find_meeting_availability` and `outlook_find_available_time` are the read-only Outlook tools in Claude's Microsoft 365 connector for work or school accounts. `outlook_email_search` searches email with sender and date filters using `Mail.Read`, or `Mail.Read.Shared` for shared mailboxes. `outlook_calendar_search` searches events using `Calendars.Read`, or `Calendars.Read.Shared` for shared calendars. The two availability tools both need `Calendars.Read.Shared`. Tools that work with dates or times also use `MailboxSettings.Read`, when granted, for the user's time zone.